`JoinMeetingOptions` and `StartMeetingOptions` are option sets whose flags are, in many cases, mapped by the React Native wrapper for the Zoom Meeting SDK. This is stated in the Android setup notes of the React Native Meeting SDK skill in the partner-built Zoom plugin, found in the GitHub repository anthropics/knowledge-work-plugins. The wording there is "many" flags, and the point appears as one of the observed setup details for Android.